Cleanup for a Claude Enterprise MCP tunnel set up with Docker Compose consists of removing the tunnel, and it comes with a condition: do it only once the tunnel is no longer needed. It isn't a routine last step of the setup. After a test tool call shows `request completed` with status `200` or `202` in the log of the `mcp-proxy` proxy, leave the tunnel in place for as long as you need it.